A live-translation product pays for quicker responses from Claude Opus 5.5 and deploys across several clouds. The team wants the same speed option after migrating to Claude Fable 5.2 and wonders whether one shared request template will still do.

The option is fast mode, requested with `speed: "fast"` in Messages API requests, and the migration depends on where each request goes:

- Where fast mode availability lists the target model for that platform or hosting option, keep `speed: "fast"` and re-baseline cost. For Claude Fable 5.2, that includes the Claude API and Claude Models on Google Cloud, both Anthropic managed and Google managed.
- On any other platform or hosting option, and in Claude Managed Agents, delete the setting.
- Claude in Microsoft Foundry works differently. For deployments hosted on Anthropic, fast mode has a separate model ID, so drop `speed: "fast"` and target a `claude-fable-5-2-fast` deployment.